`permissions.blockWritesOutsideWorkingDirectories` restricts three Claude Code tools: `Write`, `Edit`, and `NotebookEdit`. It makes them refuse paths outside the working directories, and the refusal holds in every permission mode. There is one exception, which is that some of Claude Code's own files stay outside the block. The key can go in any settings file, meaning user (`~/.claude/settings.json`), project (`.claude/settings.json`), local (`.claude/settings.local.json`), or managed settings.